**If PayPal's API hands me a cryptic error, the PayPal plugin for Claude has a command to decode it, right?**

Yes, the command is `/explain-error`. It explains a PayPal API error and provides actionable solutions. According to the plugin's listing in the Claude plugin marketplace, it handles either an error code or an error message.

The PayPal plugin has a separate command for broader trouble. Where `/explain-error` addresses a particular API error, `/doctor` diagnoses integration issues by scanning the codebase, environment and API usage patterns before offering targeted fixes.